Hana administers a GitHub organization for an open-source mapping project with dozens of contributors. She worries that any of them could release, or replace, a Model Context Protocol (MCP) server under the project's name.

The official MCP Registry, currently in preview, prevents this. GitHub authentication always grants a person their own namespace, `io.github.<your-username>/*`. Publishing under an organization namespace, `io.github.<orgname>/*`, requires being an Owner of that organization. Ordinary membership is no longer sufficient: the registry checks the membership role and grants the organization namespace only to admins. Her contributors can therefore publish under their usernames but cannot publish or overwrite servers under the organization's name.

As an Owner, Hana publishes through GitHub Actions or with a Personal Access Token that can read her role, because the interactive `mcp-publisher login github` flow cannot currently reach organization namespaces.